With the Specter plugin for Claude, users describe what they are looking for in plain English. Specter's marketplace listing says that, all within the conversation, they can then find contact details, build lists of companies and people, and revisit saved searches to discover new matches. Specter is listed under "Company discovery & research" and uses its proprietary data and live signals.